Future sessions benefit from a dream's curation when the new store is attached to them as a resource, either instead of the original input store or next to it. Dreams are a research preview in Claude Managed Agents that produce a separate, reorganized memory store. After a dream reaches `completed`, Python code filters its outputs for the `"memory_store"` type, takes the ID, and hands it to `client.beta.sessions.create`:

```python
output_store_id = next(
    output.memory_store_id for output in dream.outputs if output.type == "memory_store"
)
session = client.beta.sessions.create(
    agent=agent_id,
    environment_id=environment_id,
    resources=[{"type": "memory_store", "memory_store_id": output_store_id}],
)
```